**Q: I was going to pass the shopper's user id as a tool argument so the agent knows who it's acting for. Is that how the commerce-agents reference does it?**

It isn't. The reference agents in anthropics/commerce-agents hold identity on the server, and no request field or tool argument names a user, merchant or operator. When a session starts, the authenticated principal (the party the session acts for) is bound to an unguessable session id. Later requests carry only that id, and routes read the principal from the session record (`SessionStore.start` and `session_dependency` in `examples/demo_common/sessions.py`). The reference MCP servers take the principal from their environment, whereas a production server takes it from its request.